**Test plan: acceptance checks for a Claude Mythos 5.2 or Claude Fable 5.2 agent on Amazon Bedrock**

*Scope.* This plan covers an agent that calls Claude Fable 5.2 or Claude Mythos 5.2 through Amazon Bedrock. Bedrock serves both models on the `bedrock-runtime` endpoint only, so a feature's general Bedrock status is not accepted as evidence that it works with them. The starting reference is that endpoint's documentation page, where its missing features are listed.

*Group A: dependencies that fail review.* Anthropic's docs list neither model on Bedrock for the items below. The agent passes only if it runs without them.

| Check | The agent must not rely on |
|---|---|
| A1 | On-demand, background or keep-tail compaction, even though compaction is in beta on Bedrock generally |
| A2 | The tool runner compaction helper |
| A3 | Fallback credit |
| A4 | Mid-conversation tool changes |
| A5 | The SDK classes that connect browser use or computer use to your own browser or desktop |

*Group B: open question.* Token counting is GA (generally available) on Bedrock for Claude overall, but it is unconfirmed for these two models. Try it in staging with the exact model and record the result.

*Recording results.* A feature's platform status is GA, beta, not supported or unconfirmed. Testers should not log an unconfirmed feature as "not supported", because the label says only that it was not verified either way.